**Couldn't a studio just paste a screenplay into any LLM and ask for a summary? Why would that not be enough?**

Anthropic's case study on Jumpcut, maker of the script analysis tool ScriptSense, argues that it isn't enough. It says standard LLM summaries fall short of capturing the nuance and subtext in a screenplay. A script of 100+ pages often has multiple storylines, flashbacks and changing points of view, and the story is woven together through dialogue, scene and action descriptions, and transitions. The case study adds that these small details are what lift an award-winning screenplay above the rest.